**Summaries of overdue, due, and recently completed work**

Daily standups and weekly reviews can be run by an AI assistant that summarizes what is overdue, what is due, and what was recently finished. The summary spans a user's projects. This ability is one that the Claude marketplace listing for MeisterTask, a work management platform, attributes to an assistant after authorization, and the link to the workspace is the MeisterTask MCP server.